**Q: Any Python conventions in the mcp-builder skill for exceptions, cleanup, imports and constants?**

Yes, the Python best practices for MCP servers in Anthropic's mcp-builder skill (anthropics/skills repository) cover all four. For error handling, use specific exception types such as `httpx.HTTPStatusError` rather than generic `Exception`. For resources that need cleanup, use async context managers through `async with`. Imports should be grouped as standard library, third-party and local. Module-level constants should be defined in UPPER_CASE.

The guide's example server shows the constant style and the context manager in these two lines:

```python
API_BASE_URL = "https://api.example.com/v1"
```

```python
async with httpx.AsyncClient() as client:
```

The first is a module-level constant for the API's base address. The second opens the HTTP client inside the shared request helper.